**Moving from curl to the SDK: do I keep setting `anthropic-beta` myself?**

*My prototype for Claude Managed Agents scheduled deployments was all raw HTTP. Now I'm rewriting it with the SDK client.*

You can drop it for those calls. Scheduled deployments are in beta and require the `managed-agents-2026-04-01` header, but the SDK sets it automatically on methods under `client.beta.deployments.*` and `client.beta.deployment_runs.*`. The second group covers deployment runs, the records written for each trigger attempt.

Any requests that stay as raw HTTP still have to send the header explicitly:

```bash
-H "anthropic-beta: managed-agents-2026-04-01"
```